Five analysts in a retail group's merchandising department want to prototype a product-naming tool with Claude. The company runs on Amazon Bedrock, but nobody on the team knows how to set up access keys or roles, and the cloud group's request queue is long.

Claude on Amazon Bedrock offers a second way to sign in: bearer token authentication. A bearer token is a string that the client presents in place of AWS credentials. It suits corporate environments like this one, where a team needs Bedrock access without managing AWS credentials, IAM roles or account-level permissions.

Once the analysts have a token, they set the `AWS_BEARER_TOKEN_BEDROCK` environment variable to it. The Anthropic SDK picks the variable up when resolving credentials from the environment, and the `ant` CLI reads it too. Passing the token straight to an SDK client also works.